**`compaction_control`**

`compaction_control` is the parameter in the Anthropic Python SDK that provides SDK-based automatic context compaction, meaning the automatic compression of conversation history when token usage exceeds a threshold. It is meant for agentic workflows with tool use, where a conversation can grow very large as the agent iterates on a complex task. The Claude Cookbook recipe "Automatic context compaction" (November 24, 2025) describes the parameter and requires Anthropic SDK 0.74.1 or later. On Opus 4.6, server-side compaction is the recommended alternative.